**Cheat sheet: Resumable Messages models, platforms and price lists**

Resumable Messages is a beta Claude Platform feature for continuing a paused turn with further requests. Three lookups tell you whether a deployment can use it and where its rates are listed.

**1. Is the model supported?** Fourteen model IDs are, grouped here by family:

- Fable: `claude-fable-5`, `claude-fable-5-1`, `claude-fable-5-2`
- Mythos: `claude-mythos-5`, `claude-mythos-5-1`, `claude-mythos-5-2`
- Opus: `claude-opus-4-8`, `claude-opus-5`, `claude-opus-5-5`, `claude-opus-5-6`
- Sonnet: `claude-sonnet-5`, `claude-sonnet-5-5`, `claude-sonnet-5-6`
- Haiku: `claude-haiku-5-5`

**2. Is the platform supported?** All seven below offer the feature in beta. Two carry restrictions.

| Platform | Restriction |
|---|---|
| Claude API | None listed |
| Microsoft Foundry | None listed |
| Claude Models on Google Cloud (Anthropic managed) | None listed |
| Claude Models on Google Cloud (Google managed) | None listed |
| Claude Platform on AWS | None listed |
| Amazon Bedrock | Unavailable in AWS GovCloud |
| Amazon Bedrock (bedrock-runtime) | InvokeModel only, not Converse; unavailable in AWS GovCloud |

**3. Which price list applies?** Model pricing gives the rates of each model, and those are the rates for the requests of a resumed turn. When the requests go through a cloud platform, look in cloud platform pricing.

**Sample lookups.** A service calling `claude-sonnet-5-5` on bedrock-runtime through Converse has a supported model but an unsupported call path, so it has to move to InvokeModel first. A service calling `claude-haiku-5-5` on the Claude API passes both checks and takes its rates from model pricing. A service calling `claude-opus-5-6` on Microsoft Foundry also passes, and its rates are found in cloud platform pricing.